Moving an integration from the Messages API to Managed Agents changes where the credentials for its Model Context Protocol (MCP) servers go. With the beta MCP connector in the Messages API, each request lists its servers in `mcp_servers`, and any OAuth token travels in that server's optional `authorization_token` field. Under Managed Agents, the developer declares the MCP servers on the agent and writes no secret into the agent definition. Credentials arrive per session instead, and the mechanism that a session references to supply them is a vault.